**What dynamic filtering does to a fetched page**

Dynamic filtering, part of the web fetch tool on the Claude API, keeps the boilerplate of fetched web pages out of Claude's context. Less boilerplate in context means fewer input tokens from each page. It is one of the progressive disclosure levers, which share the principle of sending the model what the task needs. Like the others, it should be validated against the project's eval, because spend is judged per completed task and not per token.